# Design note: one error type for three Claude Platform OAuth channels

Our integration with Claude Platform OAuth, which is in beta, receives failures in several shapes. We normalize them into one internal record with the originating endpoint, an optional error string, and an optional HTTP status.

**Redirect.** Authorization errors arrive as the query parameters `error`, `error_description`, `state`, and `iss` on our redirect URI. The values are standard RFC 6749 errors apart from `user_profile_already_linked`, so a table of standard codes needs that entry added.

**PAR and token endpoints.** PAR stands for pushed authorization request. Rate limiting, an outage, an unknown `grant_type`, or an overlong parameter can each produce a response with no string `error`, possibly not in JSON. The error string is optional for this reason, and the status drives handling when it is absent.

**Revocation endpoint.** The typical refusal is HTTP 400 with JSON `error` and `error_description`. Other refusals carry only a status. Their body might not be JSON, and when it is, `error` is an object, so the parser tests the type and not merely the key's presence.

Two ambiguities shape the revocation handler:

- `400` alone doesn't identify the problem. Without a string `error`, it means that a parameter is too long, and we correct the request instead of retrying.
- `invalid_request` doesn't always mean that nothing happened. It covers a malformed ID, a credential in the query string, and sending none or several of `token`, `connection_id`, and `user_profile_id`. It also covers a user profile with too many connections for one request, where some may have ended. We finish those by `connection_id`.

Status-only `429` (too many failed requests from our IP address) and `500` go to backoff, and a persistent `500` goes to support. `501`, a disabled endpoint, goes to support without a retry.